How much drafting a clinic student does on a routine client letter depends on a setting called `pedagogy_posture`, which is `guide`, `assist` or `teach`. The setting lives in the supervisor's guide for each practice area:

```
~/.claude/plugins/config/claude-for-legal/legal-clinic/guides/<practice-area>.md
```

A missing guide, or a guide with no posture set, both result in `guide`. Reading this file and setting is the pedagogy check in `client-letter`, a skill in the legal-clinic plugin of Anthropic's GitHub repository anthropics/claude-for-legal.